**A vague request, from opening message to first query**

This sequence traces how the tres-settings-management skill, in the TRES Finance plugin for Claude Code, directs Claude to handle a user who types only "show me the settings".

**Stage 1: the organization.** Claude is told to run `query { admin { orgName } }` before anything else and to reply "You're connected to {orgName}."

**Stage 2: the menu.** Because no setting was named, the skill has Claude offer ten categories, each explained in plain language: Cost Basis, Commit Pipeline, Internal Transfers, Pricing, ERP Integration, Dashboard & Features, Staking, Reconciliation, Reports and Platform Collection.

**Stage 3: the explanations.** For the last five, Claude would describe Dashboard & Features as the UI features that are enabled, including pivot tables, vesting, payments and multi-entity. Staking is the tracking of staking rewards and the management of positions. Reconciliation sets how cross-org and subsystem reconciliation behave. Reports sets the timing, format and content of scheduled reports. Platform Collection decides which blockchains and exchanges are enabled, with their sync boundaries and filters.

**Stage 4: a narrow read.** Organization settings are fetched under `organizationSettings` in the `admin` query, and the auth token identifies the org, so no org ID is supplied. The skill forbids requesting all fields at once and asks for only the category relevant to the question. A user interested in reconciliation time windows could be answered with:

```graphql
query {
  admin {
    orgName
    organizationSettings {
      simpleMatchingStrategies {
        beforeRange
        afterRange
      }
    }
  }
}
```